**Pricing every `usage` field of a Claude eval run**

The `usage` data from a Claude eval run has several token fields, and each one gets priced:

- Base input and output tokens: the model's per-token rates.
- Cache writes: 1.25× the input price.
- Cache reads: their own rate, which differs by model.

Multiplying each token count by its price and summing gives the cost of a case, which then scales to the dollars for a full run.